Listing articles and searching are the two knowledge base operations named in the tools of Revolut LTD.'s Claude plugin. The listing tool is `list_kb_articles`, and the search tool is `search_kb`. Both come with the Revolut X plugin, which users of Claude work with through natural language and which appears in the Claude marketplace.